**I was told Web Search has to be on before Claude can put a workout routine in Apple Notes. True?**

No, Web Search is optional for this. The required piece is the "Read and Write Apple Notes" desktop extension, which runs in the Claude desktop app on a Mac and lets Claude write to the Apple Notes app there. Connect that first, because it is how the routine gets saved. Turning on Web Search adds something different: it lets Claude browse online for recent information, such as current exercise guidance and physical therapy best practices. If you want the routine to draw on recent material, enable both.